A property-management company runs a public tenant chatbot and an internal agent that pays contractors. Both share one Claude workspace and one long-lived key, and the developer wonders whether the chatbot's backend could use the payment credentials.

It could. In Claude Managed Agents (beta), anyone able to start sessions in a workspace can reference that workspace's vaults, the stores that hold secrets. Workloads with different trust levels should therefore keep their vaults in separate workspaces.

Each workload is then limited to a single workspace. The preferred method, where possible, is a Workload Identity Federation rule enabled only in that workspace. Workload Identity Federation issues short-lived Claude API access tokens to the application, which leaves no long-lived Claude API key to leak. Where it is not an option, the developer uses an API key scoped to that one workspace.